**Which Docker volumes store the session files for self-hosted Claude Managed Agents on Compose, and how do I get rid of them for good?**

Look for the label `cma-server.project=cma-server`, which marks the volumes that hold your sessions' files. Delete the database first and those volumes second:

```bash
docker compose down --remove-orphans -v
docker volume rm $(docker volume ls -q --filter label=cma-server.project=cma-server)
```

The erasure is permanent. These commands assume that you kept the stack's project name. If you set your own Compose project name, make two changes before running anything: export the name as `COMPOSE_PROJECT_NAME`, and write it after `project=` in the second command, replacing `cma-server`. A project named `demo` would use `label=cma-server.project=demo`. Skip either change and the commands can erase a different stack's data.